The heartbeat in Zoom Realtime Media Streams (RTMS) is mandatory, according to the zoom-rtms skill in the partner-built Zoom plugin of anthropics/knowledge-work-plugins. RTMS identifies its WebSocket messages with a numeric `msg_type` field, and the client must answer a message with `msg_type` 12 by sending one with `msg_type` 13. If that reply is not sent, the connection dies.